Adding just one tool to an existing session in the Claude Managed Agents beta calls for a read, modify, write sequence. First `GET` the session to obtain its current list, then add the entry locally, and finally `POST` the complete list back. Skipping the read and sending only the new tool would drop the others, because nothing is merged on the server. The reason lies in how `sessions.update()` treats `agent.tools` and `agent.mcp_servers`: each supplied array replaces the previous one in full.